A finance partner is planning budgets for a developer who charges work to both the platform and data teams. She expects him to have two allowances, one for each team, and asks why switching teams did not give him more room.

The company runs Claude apps gateway on AWS, where a pair group such as `team-platform-and-data` lets him start Claude Code on `platform-claude-opus-4-8` or `data-claude-opus-4-8`. The id decides which Bedrock application inference profile AWS bills. The gateway's own spend limits work per developer instead: he has one total and one cap per period, whichever id a session uses. By default that cap is the lowest of his groups' caps. If the lower figure is too tight for his combined work, an administrator can set a per-user cap for him.